**How do I track single sign-on logins through the Compliance API, both the good ones and the failures?**

Query the Claude Compliance API activity feed, `GET /v1/compliance/activities`, for three activity types. `sso_login_initiated` is recorded when a user starts an SSO (single sign-on) sign-in flow, `sso_login_succeeded` when a user signs in with SSO successfully, and `sso_login_failed` when an SSO sign-in attempt fails. Each of the three has an `idp_connection_id` field for the identity provider connection involved; it is optional and can be `null`. Keep paging until `has_more` is `false`, because a page may hold fewer than `limit` activities while more remain.

```
GET /v1/compliance/activities?activity_types[]=sso_login_initiated&activity_types[]=sso_login_succeeded&activity_types[]=sso_login_failed
```